The `vaadin-browserless-testing` skill belongs to the Vaadin Skills plugin in the Claude marketplace. It writes browserless tests for Vaadin Flow (Java) applications. A browserless test, in this sense, verifies a use case end to end while running inside the JVM, so it involves neither a browser nor a server.